A party that starts an MCP (Model Context Protocol) task can ask for its results to be retained for a certain time, but the party running the task is allowed to apply a different duration. A request for 60000 milliseconds might come back as 30000. The value in force has to appear in `tasks/get` responses, with `null` meaning unlimited, in the field `keepAlive`. Once that period passes for a `completed`, `failed` or `cancelled` task, deletion of the task and its results is permitted. These rules belong to SEP-1686 (2025-10-20), kept as history of the `2025-11-25` specification's experimental tasks feature.